Scope of Anthropic's dictation data handling

Dictation on the Claude mobile apps comes with stated data handling: the audio recording is deleted after conversion to text, the chat text is retained under Anthropic's retention periods, and the user's voice is not used to train models. These statements apply to consumer products such as Claude Free, Pro and Max, including when accounts from those plans use Claude Code. Commercial products such as Claude for Work and the Anthropic API are documented separately.